A `provider "anthropic"` block for Claude Platform on AWS has four arguments, and the Anthropic Terraform provider requires each of them. Below, only `platform = "aws"` is fixed; replace the region, account and workspace with your own. The workspace ID comes from a workspace that already exists, and you create the first one in the AWS Console. The AWS credentials that sign requests also need the permissions set out in the platform's IAM policies.

```hcl
provider "anthropic" {
  platform       = "aws"
  aws_region     = "us-west-2"
  aws_account_id = "123456789012"
  workspace_id   = "wrkspc_01AbCdEf23GhIj"
}
```